**Short-lived data under CMEK: where's the cutoff?**

At 24 hours. On Claude Platform, customer-managed encryption keys (CMEK) protect data at rest, and two categories fall outside that scope:

- Data that isn't at rest.
- Data with a TTL (time to live) shorter than 24 hours.

Both are encrypted with Anthropic's key instead of yours, and cache is the standard example. The features that hold this data stay available after you set up CMEK; only the key differs. When you map out which key protects what, ask two questions about each piece of data: is it stored at rest, and does it live for at least 24 hours? A "no" to either places it under Anthropic's key.